**Rewinding code in VS Code while something is queued**

Rewinding code with Claude Code in VS Code can produce a notice that an item is still waiting in the queue. Stopping Claude is the first move, and the remaining text of the notice supplies what to do next. The notice includes `A /clear is still queued` when the waiting item is a `/clear` command, or `A message is still queued` when it is a message.